**Q: How does the Small Business plugin reconcile Shopify at month end without chasing fake discrepancies?**

The month-end-prep skill in Anthropic's Small Business plugin pulls three things from Shopify separately: orders (gross, by date), payouts (net, by settlement date), and fees and refunds (the difference between the two). It then runs two different reconciliations, matching payouts to the bank and orders to revenue. Conflating them, the skill warns, produces a phantom discrepancy every month. Its example of the result reads:

```
Shopify: USD 38,400 in orders, USD 36,910 paid out, USD 1,490 in fees and refunds.
Payouts tie to the bank. Fees are coded to merchant fees.
```